Findings, in the Claude Security plugin's Early Reachability Audit, are the part of the inventory where early reachability is wrong. They comprise items classified unintended-early on any boundary; state-ordering gaps, where input is processed before the transition supposed to gate it; and boundary bookkeeping defects, such as a mechanism that authenticates without recording the crossing or state shared across connections before identity. A transition that is cheap for an attacker to drive makes a gap more reachable, not less of a gap. A defect matching no named shape is recorded under its own description and never forced into one.